Two outcomes follow the path check in a Python file-writing tool loop on the Claude API. A model-supplied path that leaves the project root is answered with a `tool_result` marked `"is_error": True` and a message like "path escapes the project root". A path that stays inside is accepted, and the tool then runs on `target`, the resolved location that was checked, instead of the raw string. The substitution is written `{**args, "path": str(target)}`.

```python
# rejected
{"type": "tool_result", "tool_use_id": block.id, "is_error": True,
 "content": "path escapes the project root"}

# accepted (run_tool is the application's tool executor)
{"type": "tool_result", "tool_use_id": block.id,
 "content": run_tool(block.name, {**args, "path": str(target)})}
```